`pypdf.PdfReader(pdf_file)` opens the PDF in Anthropic's Python example of preparing legal documents for Claude. Each page's `extract_text()` result is joined with newlines into one string. Two regular expression substitutions then clean it: the first removes page numbers, and the second collapses runs of whitespace into single spaces. The result is plain text ready to go into a summarization prompt.

```python
import re

import pypdf

reader = pypdf.PdfReader(pdf_file)
text = "\n".join([page.extract_text() for page in reader.pages])
text = re.sub(r"\n\s*\d+\s*\n", "\n", text)
text = re.sub(r"\s+", " ", text)
```